A freelance web developer pays close attention to what each coding session costs. He would like a running display of context usage under his Claude Code prompt, but he worries that a display refreshing after every reply would quietly add to his token bill, so he has avoided setting one up.

The worry does not apply to Claude Code's status line, the customizable bar at the bottom of the interface that shows the output of a shell script. The status line runs locally on his machine and does not consume API tokens, however often it refreshes. Claude Code hands the script JSON session data on stdin, and the script's printed output becomes the bar.

To get one without writing code, he can type a description into Claude Code:

```text
/statusline show model name and context percentage with a progress bar
```

Claude Code then generates a script in `~/.claude/` and updates his settings.